If a Claude model tier misses the eval's quality floor at a given effort level, a cost-reduction search presumes that lower tiers would miss at that effort as well, and tries the same tier with more effort. Raising effort improves quality too unreliably to pursue far. So once some passing configuration holds the incumbent spot at cost c*, the search allows just one or two effort increases, each into a configuration projected cheaper than c*. The presumption about lower tiers is called tier-monotonicity, and the whole move is the fail rule of the model × effort walk.